**`/v1/organizations/service_accounts`: create and list**

In the Claude API, the path `/v1/organizations/service_accounts` serves two beta operations, told apart by HTTP method. Create Service Account uses POST, and List Service Accounts uses GET:

```
POST /v1/organizations/service_accounts
GET /v1/organizations/service_accounts
```

Neither path includes an identifier. Both calls require an OAuth access token with the `org:admin` scope, and Admin API keys are not accepted for either one.